**Worked example: which writes succeed under Anthropic Sandbox Runtime (srt)?**

Consider this `~/.srt-settings.json` fragment for Anthropic Sandbox Runtime (srt), used on Linux:

```json
{
  "filesystem": {
    "denyRead": [],
    "allowWrite": [".", "/tmp"],
    "denyWrite": ["./config"]
  }
}
```

1. *A file in the current directory or /tmp.* The write succeeds. srt denies writes everywhere by default, and these two paths are explicitly allowed. Had the list been `allowWrite: []`, nothing would be writable.
2. *A file under `./config`.* The write is refused. `denyWrite` makes an exception within an allowed path, and the deny takes precedence. Reads deliberately work the other way round, with `allowRead` overriding `denyRead`, so that readable regions can be cut out of denied areas and protected regions out of writable ones.
3. *A symbolic link in the current directory that leads to a place outside both allowed paths.* The write is refused. On Linux and macOS, srt judges a write by where it lands once symbolic links have been followed, so the link gives the command nothing.
4. *A symbolic link elsewhere that leads into /tmp.* The write succeeds, because the link is just another name for an allowed place.

Now change the two write lists:

```json
{
  "filesystem": {
    "denyRead": [],
    "allowWrite": ["/", "/work"],
    "denyWrite": ["/"]
  }
}
```

Naming `/work` separately does not reopen it. On Linux and Windows the deny still wins when its entry is at or above the allow, so `/work` is read-only. Running with `SRT_DEBUG` debug logging produces a warning that names both paths.